# Before and After: Behavior Changes in Claude Code 2.1.147 to 2.1.153

Some Claude Code releases replace an existing behavior instead of adding a new feature. The table compares six such changes.

| Area | Before | After | Version |
|---|---|---|---|
| `/simplify` | Cleanup-and-fix behavior | Renamed `/code-review`, which reports correctness bugs; the old behavior was removed | 2.1.147 |
| Review findings | Reported | `/code-review --fix` applies them to the working tree after the review | 2.1.152 |
| Primary model not found | Every request failed | The configured `--fallback-model` is used for the rest of the session | 2.1.152 |
| Auto mode | Opt-in consent required | Opt-in consent no longer required | 2.1.152 |
| `--strict-mcp-config` | Stripped inline `mcpServers` from explicitly passed agent definitions | Leaves them in place | 2.1.153 |
| `/bg` during a response | Response dropped | Response continues in the background session | 2.1.153 |

The review rows carry extra detail. In 2.1.147, `/code-review` took an effort level, as in `/code-review high`, and `--comment` posted its findings as inline GitHub PR comments. In 2.1.152, the `--fix` form surfaced reuse, simplification and efficiency suggestions, and `/simplify` invoked `/code-review --fix` in that release.

The `--strict-mcp-config` change covers agent definitions passed with `--agents` or the SDK `agents` option. Version 2.1.153 also started showing a visible warning for blocked subagent MCP servers.

One further background change in 2.1.153 applies to macOS only. Background agents began appearing as "Claude Code" in Privacy & Security, and they began keeping their permission grants across upgrades.